**Distributed tracing in the Claude Agent SDK for Python**

Distributed tracing was added to the Claude Agent SDK for Python in version 0.1.60. When an OpenTelemetry span was active, the SDK propagated W3C trace context (`TRACEPARENT`/`TRACESTATE`) to the CLI subprocess, which connected SDK traces and CLI traces end-to-end. OpenTelemetry support is optional and is installed through the `otel` extra:

```
pip install claude-agent-sdk[otel]
```